Choosing a tool and running it are separate responsibilities when an application uses Claude with a Model Context Protocol (MCP) server. Suppose a user asks about their GitHub repositories and Claude determines that answering requires a particular tool. The application's server passes that choice to the MCP client, its bridge to the MCP server, and asks for execution. The client carries this out by sending a CallToolRequest.